**Q: Planning ahead here. We replay Claude's thinking blocks on every turn, and we intend to disable the advisor partway through long sessions. Any trap?**

Yes, that combination is the one to prepare for. On the Messages API, you disable the advisor tool (beta, type `advisor_20260301`, a stronger model that your executor model consults mid-generation) by removing it from `tools`. When a request removes the tool and also sends back thinking blocks from earlier turns, the API can respond with a 400 error.

The fix is to set `prefix_mismatch_behavior` to `"drop_block"`, which prevents the error. Old `advisor_tool_result` blocks are a separate matter: you don't need to strip them from the history when the tool goes away.